Omar supports a team with Macs, Linux workstations and Windows laptops. On one Linux machine the system temp partition is tiny, and he wants to know where Claude Code puts Claude's throwaway working files so that he can point them somewhere roomier.

Those files go in the session scratchpad, a per-session directory for intermediate results, helper scripts and drafts. Claude Code creates it inside its temp directory, whose path depends on the platform:

| Platform | Temp directory |
| - | - |
| macOS | `/private/tmp/claude-<uid>/` |
| Linux | `/tmp/claude-<uid>/`, or `$TMPDIR/claude-<uid>/` when `$TMPDIR` is set |
| Windows | `%TEMP%\claude\` |

To move the temp directory, Omar sets the `CLAUDE_CODE_TMPDIR` environment variable on the cramped machine. The scratchpad exists only for sessions signed in with a claude.ai account, using the Anthropic API, with `enableArtifact` not set to `false`.